# Do and don't: handling tool calls and tool results on Claude Opus 5.6

These rules cover a Messages API tool loop, in the order that one round of tool use unfolds.

## Reading the call

**Do** read the tool call's `input` (csharp, go: `Input`) with a standard JSON parser.
**Don't** search the raw JSON text with regular expressions. Compared with Claude Opus 4.5 and 4.1, Claude Opus 5.6 might escape Unicode characters or forward slashes differently, so a pattern that expects `a/b` could meet `a\/b`.

## Running the tool

**Do** review every tool that matches strings exactly if your code comes from Claude Opus 4.1.
**Don't** assume the edges are trimmed. On Claude Opus 5.6, string parameters keep their leading and trailing newlines, and those characters decide an equality test:

```python
"\nticket-42\n" == "ticket-42"          # False
"\nticket-42\n".strip() == "ticket-42"  # True
```

Whether to strip depends on the tool. A ticket lookup can strip safely, while a file writer may need the newlines.

## Adding instructions after results

**Do** begin a system message that directly follows tool results with a line that introduces its text, such as "This is a handoff note from the previous agent."
**Don't** place a bare decision or handoff note there, because Claude Opus 5.6 might ignore it.

## Reading the next response

**Do** confirm that a `text` block is present before you read it.
**Don't** treat its absence as impossible. If Claude Opus 5.6 already gave its answer through a tool, for example one that messages the user, its response to that tool's result might hold no `text` block.